Fraudulent ads, lookalike web addresses and impostor accounts all turn up in the same week, and a fraud operations supervisor at a bank wonders how much of the removal paperwork a machine can file. At Doppel, the platform that fights phishing and impersonation across channels, the answer depends on the channel. Anthropic's case study on Doppel says that nearly all paid-ad takedown requests are filed automatically. For domains and social media, a little over half of requests are filed automatically. A takedown request asks for malicious content or infrastructure to be removed. The supervisor should note that these shares describe how requests are filed and do not say how many succeed. The case study counts this automation among the efficiencies that free Doppel's analysts for work needing human judgment.